**Resolving "This version of Claude Desktop is too old for the Code tab"**

A Claude for Government member who can use Chat and Cowork normally but sees **This version of Claude Desktop is too old for the Code tab** is running an app older than 3.1623.4. Updating Claude Desktop to that version or a later one ends the message. The cause is a breaking change in release 2026.11.17.1, which set this minimum version for the Code tab.